A contractor joins a public library's organization on Claude Platform to build a reading recommendation kiosk. His code ran fine under his own account, but here every Messages API request that offers page retrieval is rejected with a 400.

The error type is `invalid_request_error`, and its message says that web fetch is not enabled. That points to an organization setting. An organization admin can turn off the web fetch tool, which lets Claude retrieve webpages and PDFs, on the Capabilities page of the Claude Console at platform.claude.com/settings/capabilities. While it is off, a request that includes an entry such as this one fails:

```json
{"type": "web_fetch_20250910", "name": "web_fetch"}
```

The contractor asks the library's admin to switch web fetch on, or removes the entry from `tools` until that happens. Once it is on, the admin can also set allowed or blocked domains on that page.